# Self-Test: Plugins and Claude Tag Bundles in the Anthropic Java SDK

**1. A beta plugins call no longer sends `ce-plugins-2026-09-01`. Is this a bug?**
No. Anthropic Java SDK 3.22.0 (2026-12-14) added plugins and plugin marketplaces outside beta, and the beta methods and commands dropped that header because the API no longer needs it.

**2. What is the beta method that writes a plugin's installation setting called?**
It has been `update` since 3.22.0. The earlier name was `set`. The rename applied to the CLI command too, and `update` is also the name outside beta.

**3. Which names changed their spelling in 3.22.0?**
The `gitlab` marketplace source and the `cli` component type began following each language's spelling of GitLab and CLI. Names with the word sha began following each language's spelling of SHA: `commit_sha` and `last_sync_read_sha` on plugin marketplaces, and `sha` on the beta Managed Agents commit checkout.

**4. Which release put plugin IDs into organization plugin analytics?**
That was 3.23.0 (2026-12-16). Two other analytics additions followed. Version 3.24.0 (2026-12-16) added each user's tagged request count to the analytics users report, and 3.25.0 (2026-12-18) added connector file upload and download counts to user analytics.

**5. A project on 3.22.0 wants to rename a Claude Tag Bundle. Is its version sufficient?**
It is not. Version 3.22.0 added read-only repositories to Claude Tag Bundles. Creating and renaming bundles, along with bundle credentials and domains, came in 3.27.0 (2026-12-22).